**Q: Some computer use calls from Claude reach me with `"input": {}`. My validator rejects them as malformed. Is that a bug?**

Those calls are valid. Four members of `computer_toolset_20260801` take no parameters:

- `screenshot` captures the full display, and you return it as an image.
- `cursor_position` asks for the cursor's current `[x, y]`, which you report as text, for example `X=512, Y=384`.
- `left_mouse_down` presses the left button wherever the cursor is.
- `left_mouse_up` releases it at the current cursor position.

The two button members rely on an earlier `mouse_move` to place the cursor. Let your validator accept blocks like this one:

```json
{
  "type": "tool_use",
  "id": "toolu_01Ekh3vqB6yTs2mNc4Rw8pLd",
  "name": "cursor_position",
  "toolset_name": "computer",
  "input": {}
}
```